A support agent for a paid online workshop gets three messages in one morning: one attendee wants their pass checked, another needs it changed, and a third is cancelling. Each request concerns one ticket, which the Zoom Events API addresses by event ID and ticket ID together. According to the Events reference in the Zoom plugin, a partner-built Claude plugin in Anthropic's knowledge-work-plugins repository, the HTTP method decides the action:

```
GET    /zoom_events/events/{eventId}/tickets/{ticketId}   getTicketDetails
PATCH  /zoom_events/events/{eventId}/tickets/{ticketId}   Updateticket
DELETE /zoom_events/events/{eventId}/tickets/{ticketId}   deleteTicket
```

GET retrieves the ticket, PATCH updates it and DELETE removes it. The update operation ID is spelled `Updateticket`, with a capital U and a lowercase t, unlike its two neighbours. All three paths follow the base URL `https://api.zoom.us/v2`.